After a config change, a pharmacy inventory forecaster kept answering normally, but none of its forecasts included the senior model's plan anymore. The developer's alert rule grouped two different codes under "advisor down" and gave no hint where to look.

The forecaster uses the advisor tool, a Messages API beta (header `advisor-tool-2026-03-01`) that lets an executor model consult an advisor model named in the tool definition's `model` field. Its errors appear inside the `advisor_tool_result` block while the request itself succeeds. `error_code: "model_not_found"` says the configured advisor model is not available, so the `model` value in the tool definition is the thing to check. `error_code: "unavailable"` is the catch-all for any other advisor failure, one with no more specific code. Splitting the alert in two shows which case the forecaster is in.